To prepare for a partners' meeting, an operations lead has been opening client records one after another and copying figures into a note. An hour in, he is still far from the end of the client list, and he wishes he could put a single question to all of it.

The Dext connector for Claude addresses this. It brings a firm's practice data from Dext, a bookkeeping automation platform, into Claude, so users can ask questions across the whole client portfolio instead of clicking through it. The answers are grounded in live Dext data. He asks in ordinary language, and the marketplace listing offers three examples: "which clients have high-severity data health issues?", "what's the VAT position for my practice this quarter?" and "where did the team's time actually go last month?" His firm needs a Dext practice account to use it.